**`agent.model` and `agent.mcp_servers` in a session**

In the example response of the Claude API's beta Get Session endpoint, a Managed Agents session's `agent.model` is an object with four fields: `id`, `effort`, `inference_geo` and `speed`. The `agent.mcp_servers` array lists MCP servers, each with a `name`, `type: "url"` and a `url`.

```json
"mcp_servers": [
  {
    "name": "example-mcp",
    "type": "url",
    "url": "https://example-server.modelcontextprotocol.io/sse"
  }
],
"model": {
  "id": "claude-opus-5-5",
  "effort": {
    "type": "low"
  },
  "inference_geo": "inference_geo",
  "speed": "standard"
}
```